**Q: I'm new to Anthropic's Terraform provider. Is there a way to pull a list of agents into my configuration instead of looking them up by hand?**

The Anthropic Terraform provider, kept in the GitHub repository anthropics/terraform-provider-anthropic, includes a data source named `anthropic_beta_bedrock_agents` that returns a list of agents. The list appears in its read-only `items` attribute, so you read from it rather than set it.

```hcl
data "anthropic_beta_bedrock_agents" "all" {}

output "agents" {
  value = data.anthropic_beta_bedrock_agents.all.items
}
```

Keep in mind that the provider is in public beta. Anthropic describes it as beta pre-release software and warns that there may be breaking changes that require updates to your configuration. Install it with `source = "anthropics/anthropic"`, the only official source address.